Claude Fable 5.1 and Fable 5 are listed for keep-tail compaction on all supporting platforms but one, Microsoft Foundry (hosted on Azure). Keep-tail compaction is the Messages API beta that summarizes older turns and lets the application resend recent turns verbatim after the summary block. Claude Fable 5.2 has a second gap: besides Azure-hosted Foundry, plain Amazon Bedrock does not list it, although Amazon Bedrock (bedrock-runtime) does.